A vineyard's harvest-planning tool is being moved to a cloud account, and the setup form that its developer drafted has two checkboxes, "AWS" and "Google". The tool depends on a stored, versioned bundle of model, system prompt and tools that each run refers to by ID.

That bundle is an agent configuration in Claude Managed Agents, and "AWS" is too vague for it, since AWS has two options. One is Amazon Bedrock, where some agent configuration behavior works differently. The other is Claude Platform on AWS. On Google Cloud, the route is Claude Models on Google Cloud (Anthropic managed). All three are in Beta, as is the Claude API itself, and the feature's required beta header is `managed-agents-2026-04-01`. Her form needs three named cloud choices in place of the two checkboxes.